With dozens of stored secrets to keep apart, Gustavo, who manages tooling for a chain of bike shops, wants each one to carry a readable name and a few tags. He needs the size limits before he settles on a naming scheme.

The `anthropic_beta_vault_credential` resource in the Anthropic Terraform provider has two optional arguments for this. `display_name` is a human-readable name for the credential, up to 255 characters. `metadata` is a map of strings for arbitrary key-value data, limited to 16 pairs, with keys up to 64 characters and values up to 512 characters.

```terraform
display_name = "Example credential"
metadata     = { environment = "production" }
```

A scheme with 20 tags per credential would exceed the 16-pair maximum, so Gustavo keeps his list within it. Either argument can be left out entirely.